**I assumed anything marked required always gets serialized in the Anthropic Go SDK. But I forgot `Model`, and the key was missing from the JSON entirely. Bug?**

That is the intended behavior. Being required doesn't guarantee that a field's zero value is sent. Maps, slices, string enums and every struct except `time.Time` carry the `omitzero` tag, which makes the encoder skip a zero value. The SDK leaves them out of the body or query when they are zero, whether or not the Claude API requires them. `Model` is a string enum, so an unset one disappears. Set it explicitly:

```go
params := anthropic.MessageNewParams{
	Model:     anthropic.ModelClaudeOpus5_6,
	MaxTokens: 1024,
	Messages: []anthropic.MessageParam{
		anthropic.NewUserMessage(anthropic.NewTextBlock("hello")),
	},
}
```

The required fields whose zero values do get sent are primitives and `time.Time`.